In the Configuration Interaction Audit of the Claude Security plugin for Claude Code, each fix is delivered as a patch file under the stage's `fixes/` directory and reported as unverified. Claude is told never to edit the user's checkout. If a fix is written for a finding that has not been confirmed, it takes the prefix given in `SKILL.md`, the file whose rules bind the attack-surface-analysis pipeline, and it is counted nowhere.